**Structured values and free text in one file**

To keep both structured configuration and free-form context for a Claude Code plugin, Anthropic's `plugin-settings` skill puts them together in a single file. Values such as the boolean `enabled: true`, the string `setting1: value1`, the number `numeric_setting: 42` and the list `list_setting: ["item1", "item2"]` go in YAML frontmatter enclosed by `---` lines. Prompts or extra context go in the markdown that follows. This two-part layout is the format of `.claude/plugin-name.local.md`.